`claude-fable-5-2` and `claude-mythos-5-2` are Active, Anthropic's status for fully supported and recommended models, with tentative retirement not sooner than November 9, 2027. `claude-fable-5-1` and `claude-mythos-5-1` are also Active and retire not sooner than September 1, 2027. For `claude-fable-5` and `claude-mythos-5`, likewise Active, the date is not sooner than June 9, 2027. These dates apply to Anthropic-operated platforms such as the Claude API, and partner-operated platforms set their own.